**Fixed values followed by trailing flags**

A deployment command may need two fixed inputs, what to deploy and where, followed by options such as `--force --skip-tests`. Anthropic's plugin-dev plugin covers this case in its command-development skill, where `/deploy api staging --force --skip-tests` becomes "Deploy api to staging environment with options: --force --skip-tests". Both flags land in the third placeholder of the Claude Code slash command's prompt:

```markdown
Deploy $1 to $2 environment with options: $3
```

The skill presents this mix of positional and remaining arguments under the heading "Combining Arguments".